**Feeding a virtual camera into a Zoom Video SDK session**

Sending loaded or generated frames into a session requires one assignment, made before the app joins:

```cpp
session_context.externalVideoSource = new VirtualCamera();
```

The assigned object stores the `IZoomVideoSDKVideoSender*` it is given in `onInitialize` and also overrides `onStartSend`, `onStopSend`, `onPropertyChange` and `onUninitialized`. According to the Zoom plugin's Linux Video SDK guide in Anthropic's knowledge-work-plugins repository, those five methods are what the class provides when it implements the interface `IZoomVideoSDKVideoSource`.